**The `GetForecast` class and its declarations**

`GetForecast` is the `MCP::Tool` subclass that defines the forecast tool in the Ruby version of the Model Context Protocol (MCP) weather server tutorial. It declares a name, a title, a description, annotations and an input schema with two required, range-limited numbers. `WEATHER_TOOL_ANNOTATIONS` is a hash of hints telling hosts that the tool only reads data from an outside service; annotations are not guarantees, so hosts should rely on them only for trusted servers.

```ruby
class GetForecast < MCP::Tool
  tool_name "get_forecast"
  title "Get Weather Forecast"
  description "Get weather forecast for a location."
  annotations(**WEATHER_TOOL_ANNOTATIONS)
  input_schema(
    properties: {
      latitude: { type: "number", minimum: -90, maximum: 90,
                  description: "Latitude of the location" },
      longitude: { type: "number", minimum: -180, maximum: 180,
                   description: "Longitude of the location" }
    },
    required: ["latitude", "longitude"]
  )
end
```